**My computer restarted an hour ago and a Claude Code background session now says failed. I assume the work is lost and I should dispatch it again from scratch?**

There's no need to start over. After a shutdown, agent view (`claude agents`, in research preview) marks a running background session as failed when it wasn't waiting on your input and had last made progress within the past 48 hours. Attach to the row, meaning enter its full conversation, or reply to it, and the session restarts from its saved conversation. To have Claude pick the interrupted work back up, send the session a reply that asks it to continue.